**Matching a Form.io task to a skill**

Configuring server-side behavior in Form.io falls to formio-actions, while looking up API endpoints falls to formio-api. Turning a plain-language idea into an app is handled by formio-application. On the Angular side, formio-angular is the framework implementor, formio-angular-form covers embedding a form, and formio-angular-resources works on a resource NgModule. All six skills come with the Form.io plugin for Claude, available in the Claude marketplace.